Telling two 400 responses apart

At an accounting software company, an on-call engineer named Luis sees skill lookups failing. His logs record only "400", so he cannot tell which problem occurred.

The status alone does not settle it, because the Claude API's beta Get Skill endpoint, `GET /v1/skills/{skill_id}`, lists two error codes that share HTTP status 400:

- `claude_code_key_creator_not_member`
- `organization_on_hold`

The code appears in the response body as the value of `error.details.error_code`. Luis should parse the body of a failed request and log that value next to the status, which lets him distinguish one case from the other.

His handler also needs a fallback branch. These two codes are not the only possible failures, since Get Skill, like any method, can return the general HTTP errors too.